**Q: I noticed there's no CEO or CFO listing on the banking tear sheets from the S&P Global plugin. I assume that's deliberate?**

A: It is. The Investment Banking / M&A reference of S&P Global's tear-sheet skill, in the anthropics/financial-services repository, says plainly: "Do not include a Management Team table." Two reasons are given. First, no S&P Global tool returns executive data, a point the reference ties to the skill's Data Integrity Rule 10. Second, filling the gap from the model's training data is ruled out, since in the reference's words "Management names from training data will be stale."